The modelcontextprotocol/registry repository holds the code for the official MCP Registry service, the catalog of publicly available Model Context Protocol (MCP) servers. That codebase supports the official hosted instance only and is not intended for external deployments. The MCP Registry Working Group makes no commitment to deliver an enterprise-ready or reusable registry implementation; any such commitment is outside its scope.